**"Open in editor" in a WSL session**

The "Open in editor" action in Claude Code Desktop adapts to a WSL session, which is a Code tab session running inside a WSL 2 distribution on Windows. It launches VS Code connected to that distribution through Remote - WSL (https://code.visualstudio.com/docs/remote/wsl). The editor is thus attached to the same distribution in which the session's Claude Code process, tools and git execute.